**Immutability of plugin versions**

Versions of a Claude Enterprise plugin are immutable: once stored, a version does not change. A plugin is a package that extends Claude for an organization's members, and each upload of it becomes a separate version. That rule covers three origins: an upload through the Plugins API (`POST /v1/organizations/plugins/{plugin_id}/versions`), an upload in claude.ai, and a synchronization from a Git repository. The accumulated history can be listed with `GET /v1/organizations/plugins/{plugin_id}/versions`.